**`path escapes plugin directory` in Claude Code**

The `path escapes plugin directory` error means Claude Code rejected a component path, declared in `plugin.json` or in a marketplace entry. The plugin still loads, without that component. A path is rejected when it resolves outside the plugin root, either as written, like `../shared-utils`, or through a symlink that leads outside the plugin. Links between plugins within one marketplace are the exception to the symlink rule. The check covers plugins loaded in place as well as cached copies.